# Finding the Right Tool Name in the Vybit Notifications Plugin

Vybit Notifications is a Claude marketplace plugin that integrates Claude with the Vybit platform so that push notifications with personalized sounds can be sent through it. Vybit calls a notification endpoint a "vybit," and the plugin lets Claude create and manage vybits and trigger notifications with custom sounds. The plugin's tools fall into groups by name, and this guide shows where to look for a given kind of task.

**If the task is creating, managing or triggering vybits,** look at `vybit_create`, `vybit_list`, `vybit_get`, `vybit_update`, `vybit_delete` and `vybit_trigger`.

**If the task involves public vybits or a subscription to one,** the relevant names are `vybits_browse_public` and `vybit_get_public`, followed by `subscription_create`, `subscriptions_list`, `subscription_get`, `subscription_update` and `subscription_delete`.

**If the task is about sounds,** the plugin has `sounds_list` and `sound_get`.

**If the task is reviewing notification logs,** the tools are `logs_list`, `log_get`, `vybit_logs` and `subscription_logs`.

Spelling matters when citing these tools. Several listing tools use a plural (`sounds_list`, `subscriptions_list`, `logs_list`), but the one for vybits is singular: `vybit_list`.